**Troubleshooting Claude Code PreToolUse hooks**

`PreToolUse` hooks are handlers that Claude Code runs before a tool call. They return a `permissionDecision` of `"allow"`, `"deny"`, `"ask"` or `"defer"`.

**The hook returns `"allow"`, but a prompt still appears.** `"allow"` does not skip the prompt for actions that no mode auto-approves or for reads from network paths. Tools that an Agent SDK app marks `always_ask` still need approval unless the permission mode approves the call. `AskUserQuestion` and `ExitPlanMode` need `updatedInput` paired with `"allow"`. Deny and ask permission rules are evaluated regardless of the hook's answer.

**Another hook may be overruling yours.** When hooks disagree, precedence is `deny` > `defer` > `ask` > `allow`. If a competing hook returned `"ask"`, the label on the prompt shows its origin: `[settings]` for any settings file or agent frontmatter, `[plugin:<name>]` for a plugin's hook, and `[skill]` for skill frontmatter.

**A plan review hook never fires after `/plan`.** `ExitPlanMode` is the tool that asks the user to approve a plan before Claude leaves plan mode. When `/plan` opens a sidebar, Claude carries out the plan without calling that tool. `/plan` enters plan mode instead if a hook in a settings file or a plugin's `hooks/hooks.json` names `ExitPlanMode` in its matcher when the session starts. If your review relies on a skill's hook, a `*` matcher or a permission rule on `ExitPlanMode`, turn off the sidebar.

**Plan edits returned in `updatedInput` have no effect.** If the hook's `tool_input` contains `planFilePath`, Claude Code ignores the plan content and path in `updatedInput` and re-reads the file once the hooks have run. Write the changes to the file at `planFilePath`.